**What a chart from the code execution tool carries**

Say Claude renders an image with the code execution tool, and an application fetches it through the Files API on the Claude API. If the file is a supported one, it arrives marked, and the same holds for supported audio and video files. The application's request and response code needs no modification. The marking, reported on September 1, 2026, consists of C2PA Content Credentials.